# What Claude accepts and what it reads

Uploads to Claude fall into two groups, documents and images. Knowing that a format is accepted is only the first question. The second is how much of the file Claude can interpret.

Ten document types are supported: PDF, DOCX, CSV, TXT, HTML, ODT, RTF, EPUB, JSON and XLSX. The last carries a condition, because XLSX uploads work only when the account has code execution and file creation enabled. The image list is shorter, with four entries: JPEG, PNG, GIF and WebP.

Among documents, the dividing line runs between PDF and everything else. A non-PDF document gives Claude its text alone. When a DOCX proposal or an EPUB book contains photographs or diagrams, those embedded images can't be read or interpreted. An image file, by contrast, is a supported upload in its own right, so a diagram saved as a PNG can be attached directly.

Pixel dimensions matter for such images. A chat accepts them up to 8000x8000 pixels. At the other end, 1000x1000 pixels or larger is the size to aim for, and small or low-resolution images are best avoided where possible.

Projects, which have a Files section for uploads, follow a similar pattern. In a classic project (the new version of projects has different limits), content is obtained by text extraction only, except in the case of multimodal PDFs. The amount of extracted text has consequences too: additional token limits may apply based on the length of the extracted content, on top of the limits on file size and count.